Tracing for the Anthropic TypeScript SDK can be configured client by client, at the moment each client is constructed. A developer who has built an OpenTelemetry tracer provider and wants to choose a content mode passes both in one constructor option: the provider under the key `tracerProvider`, and the mode under `traces` as `contentMode`. That option is called `openTelemetry`.

```typescript
const client = new Anthropic({
  openTelemetry: {
    tracerProvider: provider,
    traces: { contentMode: "content" },
  },
});
```